The `created_by` actor object attributes a memory version to whoever produced it. Memory versions are the immutable per-mutation snapshots kept by Claude Managed Agents memory stores, a public beta. The object's `type` is one of `session_actor`, `api_actor`, or `user_actor`. Two more fields, `redacted_at` and `redacted_by`, are recorded on a version after it has been redacted, which is the operation that scrubs content from a historical snapshot.